**How to Write Risks and Options with `feature-risk-assessment`**

These steps follow the `feature-risk-assessment` skill of Anthropic's `product-legal` plugin, which drafts a deep assessment of one feature for attorney review.

**Step 1: Limit the list.** Aim for 2-5 distinct risks, not 15.

**Step 2: Fill in seven fields for each risk.** They are Scenario, Who gets hurt, How likely, How bad if it happens, Existing mitigations, Gap, and Residual risk. The last field states whether the risk left after existing mitigations is acceptable or needs more.

**Step 3: Be concrete.** A scenario spells out what would have to happen for things to go wrong; "data breach" alone is too vague. Likelihood and severity each get Low, Medium or High with a reason attached, as in "Low — would require both X and Y to fail simultaneously."

**Step 4: Lay out 2-3 realistic paths.** The skill's template is this table:

```markdown
| Option | Description | Risk reduction | Cost |
|---|---|---|---|
| A: Ship as designed | [current plan] | None | None |
| B: Ship with [mitigation] | [change] | [how much] | [eng effort, timeline, UX] |
| C: Don't ship [component] | [scope cut] | [how much] | [product impact] |
```

**Step 5: Recommend one option.** Explain why, what risk remains, why that is acceptable, and who accepts it. If the answer is "not my call", name who decides and what that person needs to know.

**Step 6: Calibrate before finalizing.** Check the draft against the Risk calibration section of `~/.claude/plugins/config/claude-for-legal/product-legal/CLAUDE.md`. The ratings should track the company's actual risk appetite, regulatory posture and litigation history. The skill's illustration is a consent decree: a company under one might rate a risk "High" where another company would rate it "Medium".